New tools join a homebrewing assistant almost every month. Its maintainer has to decide whether links returned by a future tool should be openable from day one or only after someone approves that tool.

The `url_sources` parameter of the Claude API's web fetch tool offers two filters that answer this differently. Under `"except"`, the named tools are left out, and a tool added to `tools` later counts as a URL source. Under `"only"`, the named tools alone count, and a later addition doesn't. For approval first, the maintainer picks `"only"`:

```json
"url_sources": {
  "client_tool_results": {
    "type": "only",
    "tools": [{ "type": "tool_reference", "name": "hop_catalog" }]
  }
}
```

A link seen solely in a new tool's result then fails with `url_not_in_prior_context` until that tool's name joins the list. Every listed name must match a client tool in the request.